**Q: We run our books on NetSuite, which is bigger than what most small shops use. Can the report-builder skill in Anthropic's Small Business plugin work with it, and does it get anything extra?**

Yes to both. The report-builder skill, part of the Small Business plugin in the GitHub repository anthropics/knowledge-work-plugins, describes NetSuite as common at the larger end of the small-business segment. It pulls the same metric families that it maps for QuickBooks, such as revenue, expenses, receivables and payables aging, cash position and sales by customer. The two tools it uses are `ns_runReport` and `ns_runCustomSuiteQL`. NetSuite also adds two things beyond those families: cost of goods sold (COGS) at the item level, and inventory valuation.